**I was about to deserialize Claude's text blocks by hand in C# after `Create<T>()`. A colleague says that's redundant. Is it?**

Your colleague is right. With structured outputs, the Claude C# SDK parses each text block back into `T`, the class or record you named in the `Create<T>()` call. The parsed value comes from `block.Parsed()`.

For a response returned by `client.Messages.Create<ContactInfo>(...)`, pick out the first typed result like this:

```csharp
if (response.Content.Select(block => block.Parsed()).OfType<ContactInfo>().FirstOrDefault() is { } contact)
{
    Console.WriteLine(contact);
}
```

`Select` collects the parsed value of each block, `OfType<ContactInfo>()` keeps only `ContactInfo` instances, and `FirstOrDefault()` takes the first. The body of the `if` runs only when such a result exists, and inside it `contact` is ready to use.